A warehouse agent built on the Claude API adjusts inventory by running scripts through a shell. The operations manager asks for a record of each adjustment, with item and quantity, plus a chance to stop large ones. The developer starts writing regular expressions to pull those values out of command strings, and the patterns keep breaking.

The better fix is to promote the action to a dedicated tool, meaning a tool defined for that one action in place of a general bash command. Bash hands the harness (the developer's code that handles Claude's tool calls) an opaque string. A dedicated tool hands it an action-specific hook with typed arguments.

With item and quantity arriving as separate arguments, the harness has four abilities: it can intercept the call, gate it behind approval, render it in a custom interface, or audit it. The manager's two requests map to auditing and gating.